**Pinning a shared plugin link to a branch or tag**

A plugin install link for the Claude Code VS Code extension can fix the marketplace at a particular branch or tag, provided that the marketplace is outside the `anthropics` GitHub organization. Write the marketplace's source in the `marketplace` parameter of the `install-plugin` URL as usual, then append `%23` and the branch or tag name. The link below pins a placeholder marketplace, `owner/repo`, to an example tag named `v1.0`:

```text
vscode://anthropic.claude-code/install-plugin?plugin=my-plugin&marketplace=owner/repo%23v1.0
```